**Q: I keep hearing about "forked" subagents in Claude Code. What does a fork actually get from my session, and do I have to switch the feature on?**

You don't have to enable it. Claude Code 2.1.232 turned subagent forking on by default. A subagent spawned with `subagent_type: "fork"` inherits the full conversation and the prompt cache, so it starts with everything that was said before it was spawned.

That release also changed where spawned agents run. In interactive sessions, agent spawns that aren't teammates began running in the background by default. Both conditions matter: the background default covers non-teammate spawns, and it was stated for interactive sessions.